On Claude Platform, cost per completed task is the basis for comparing one Claude model with another. It replaces the per-token price as the yardstick because failed attempts are billed too. The measure also credits efficiency: a more capable model can finish a task with less work, and that saving can offset much of the premium it charges per token.